`HTTPS_PROXY` and `NO_PROXY` in Claude Code managed settings override the app's values separately in Claude Desktop on 3P, version 1.44121.1 or later. A managed `HTTPS_PROXY` replaces the proxy that the app would give the agent (the Claude Code engine), and the app's loopback `NO_PROXY` entries stay in place. A managed `NO_PROXY` replaces the app's list. When the app is also supplying the proxy, it appends its loopback entries to the managed value.